**How to Add an Approval Gate to a Go Tool**

These steps apply to the beta tool runner (`BetaToolRunner`, package `toolrunner`) in the Anthropic Go SDK, which runs Claude's tool calls automatically. The goal is a `send_email` tool that sends only to approved recipients. The functions `approved` and `sendEmail` are your own application code.

1. Define the input struct, with `jsonschema` tags from which the schema is generated.
2. Create the tool with `toolrunner.NewBetaToolFromJSONSchema`, passing a name, a description and a handler.
3. Make the approval check the first statement in the handler, ahead of `sendEmail`.
4. On denial or failure, return an empty `anthropic.BetaToolResultBlockParamContentUnion{}` along with the error.
5. On success, fill `OfText` with a text block and return a `nil` error.

```go
type SendEmailInput struct {
    To string `json:"to" jsonschema:"required"`
}

sendEmailTool, err := toolrunner.NewBetaToolFromJSONSchema("send_email", "Send an email",
    func(ctx context.Context, input SendEmailInput) (anthropic.BetaToolResultBlockParamContentUnion, error) {
        if !approved(input.To) {
            return anthropic.BetaToolResultBlockParamContentUnion{}, fmt.Errorf("denied by the user: %s", input.To)
        }
        if err := sendEmail(input.To); err != nil {
            return anthropic.BetaToolResultBlockParamContentUnion{}, err
        }
        return anthropic.BetaToolResultBlockParamContentUnion{
            OfText: &anthropic.BetaTextBlockParam{Text: "sent to " + input.To},
        }, nil
    },
)
```

Two further checks complete the job. When Claude makes several tool calls in one turn, their handlers run concurrently, so `approved` may be entered by more than one handler at once and has to be safe to call in parallel. The runner should also keep `MaxIterations` set, since that value bounds the loop whether calls are approved or denied.